**I already reject `..` in paths from Claude's text editor tool. Am I covered?**

Not fully. In the Claude API text editor tool, `path` is untrusted model output, and `..` is only one way out of your project directory. Symlinks, absolute paths outside the root and URL-encoded traversal such as `%2e%2e%2f` must be rejected too. Fix a project root, resolve each `path` to its canonical form with your language's built-in path utilities before executing any command, and refuse whatever escapes. In Python:

```python
from pathlib import Path

ROOT = Path("/srv/project").resolve()

def safe_path(raw):
    if "%2e%2e" in raw.lower():
        raise ValueError("encoded traversal rejected")
    target = (ROOT / raw).resolve()
    if not target.is_relative_to(ROOT):
        raise ValueError("path escapes project root")
    return target
```

Never call `open()`, `writeFile` or `unlink` directly on the raw `path` value; operate on the validated result.